**Asking a question about a retrieved page in one Go message**

To have Claude answer "How do I authenticate?" from a retrieved documentation passage and cite it, a Go program can send the passage and the question together in a single user message of the Claude API. The passage travels as a `search_result` block with citations switched on, and `anthropic.NewTextBlock` supplies the question. In the Anthropic Go SDK, the function that combines both blocks is `anthropic.NewUserMessage`.

```go
result := anthropic.ContentBlockParamUnion{OfSearchResult: &anthropic.SearchResultBlockParam{
    Source:    "https://docs.example.com/auth",
    Title:     "Authentication",
    Content:   []anthropic.TextBlockParam{{Text: "Send the API key in the Authorization header."}},
    Citations: anthropic.CitationsConfigParam{Enabled: anthropic.Bool(true)},
}}
msg := anthropic.NewUserMessage(result, anthropic.NewTextBlock("How do I authenticate?"))
```